**`skills.authoring` and the Claude for M365 Skills menu**

Listing `skills.authoring` in `disabled_features` is one way for an organization to turn off skill authoring in Claude for M365; the Office Agents page of the Enterprise Admin Console is another. With authoring off, the Skills menu offers none of **Save to claude.ai**, **Upload skill** or **Edit skill**. This affects administrators who undo a store swap on Windows, meaning they move a restored earlier store back out of the Office folder. Users can't preserve skills through those menu actions, so the administrator keeps the folders that were moved out.